After a configuration change, a recipe-planning app gets "not found" from every call to the Claude API. The developer assumes the URL is wrong, but that is only one of four candidates.

HTTP 404 Not Found, with the error type `not_found_error`, is what the Claude API returns in each of these cases:

- The model ID contains a typo.
- The model ID has been retired.
- The model ID exists but is not available to the organization.
- The API endpoint is invalid.

Since three of the four concern the `model` value, it deserves a check along with the path. The developer should compare it with the exact IDs in the models documentation and call `GET /v1/models` to see which models the organization can use. A 404 is not retryable, so the request has to change before it is sent again.